Consider three developers using Claude Managed Agents. One wants nothing more than tool execution on her own machines; she uses self-hosted sandboxes and leaves the service to Anthropic. Another must keep agents, sessions, and session history in storage that he runs himself. The third must send model calls to Microsoft Foundry, and the same would hold for Amazon Bedrock, Claude Models on Google Cloud (Google managed), or her own model gateway. The second and third developers both need self-hosted Managed Agents.